**How the clinical-trial-protocol-skill controls a run**

The clinical-trial-protocol-skill, published in Anthropic's GitHub repository anthropics/life-sciences, generates clinical trial protocols for medical devices or drugs. Its main file acts as an orchestrator: it directs Claude through numbered steps, and the detailed instructions for each step live in a separate markdown file called a subskill file. Three rules shape how a run unfolds.

The first rule concerns the opening. On invocation, the skill instructs Claude to display a welcome message with a mode selection and then wait for the user's answer. The choices are 1 for Research Only, 2 for Full Protocol and 3 for Exit.

The second rule is lazy loading, meaning that a file is read on demand. Claude is told to open a step's subskill file only when that step is about to execute, and not to read such files in advance or "to prepare". The file `references/01-research-protocols.md`, for example, is read at the moment Step 1 needs to run. The skill gives its reason: pre-reading all subskills wastes context and memory. Steps also run one after another and not in parallel, and the protocol development steps, 2, 3 and 4, execute in that order.

The third rule is progress tracking. After each step, Claude is to update `waypoints/intervention_metadata.json`, one of the waypoint files in which the skill stores its working data. The user is also shown a progress indicator. The skill offers two sample wordings, "Progress: 3/6 steps complete" and "Progress: 2/2 research steps complete".